**Q: To keep things moving, can my Java event loop just reply `allow` whenever a Claude Managed Agents tool call stops and waits?**

Don't do that. Under the `auto` permission policy (Java SDK 2.63.0 or later), a tool call can pause until your application approves or rejects it, and the loop that streams the session's events is the code that answers. That loop should never respond `allow` to every paused call. What it should do depends on whether a person is present. If someone is watching the run, that person can decide on each paused call. If nobody is watching, for example in a scheduled or background job, the loop should answer `deny`.